A museum's audio-guide team revises the custom skill behind its script-writing agent before every exhibition. The developer's workaround is to create another skill each time with a suffix in its name, so five near-copies now exist under five IDs.

Skills in the Claude Skills API are versioned, so one skill can carry all its revisions. CreateVersion adds a new version to an existing skill, and ListVersions shows the versions it has:

```http
POST /v1/skills/{skill_id}/versions
GET  /v1/skills/{skill_id}/versions
```

A Claude Managed Agents agent can name a version in its `skills` list:

```json
{ "type": "custom", "skill_id": "skill_abc123", "version": "1" }
```

The Skills API is out of beta, so the version calls need only `anthropic-version` and an API key. The agent endpoints are in beta and also require `anthropic-beta: managed-agents-2026-04-01`.